`workspace_id` is the Python option that overrides the `ANTHROPIC_AWS_WORKSPACE_ID` environment variable when a Claude Platform on AWS SDK client (beta) is created.

```python
from anthropic import AnthropicAWS

client = AnthropicAWS(workspace_id="your-workspace-id")
```

Other SDKs spell it their own way: `workspaceId` in TypeScript and PHP, `WorkspaceID` in Go, `.workspaceId()` in Java, `AwsClientOptions.WorkspaceId` in C#, and `.workspace_id()` in Rust.